What should be the primary key? A C# developer at a surveying-instruments company has been joining email address and course title into one string to identify each staff course record, and wonders whether it will hold up.

Claude Academy enrollments from the Admin API already carry a stable identifier. Each enrollment, one member's record in one course, has an `id` such as `acen_01HXYZABCDEFGH` that stays the same when the enrollment changes. The C# and Go SDKs call it `ID`, and Java exposes `id()`. Email addresses and course titles, by contrast, can change.

With `ID` as the key, each newly read enrollment is matched to the stored row and updates it. This also handles the `updated_at_gte` filter, which lists changes since a timestamp but can return unchanged enrollments too; they land on their existing rows. The endpoint serves Claude Enterprise organizations without HIPAA readiness enabled.